**Checklist for moving a "pick A, B, or C" request off a prefill?** *It currently ends with an assistant message, `The answer is (`, on `claude-opus-4-5-20251101`. I'm switching to Claude Haiku 5.5.*

Only Claude 4.5 and earlier models accept that final `assistant` message, so Claude Haiku 5.5 needs four changes:

1. Set the model to `claude-haiku-5-5` and remove the `assistant` message.
2. In the system prompt (the `system` field), ask for only the answer's letter.
3. Set `max_tokens` high enough for the whole response.
4. Read the letter from the response's `text` block.

Step 3 deserves care. On models where thinking is always on or on by default, thinking tokens also count toward `max_tokens`, and Claude Haiku 5.5 has thinking on by default. In step 4, the `text` block can follow a `thinking` block.